Late on a Friday, a systems engineer at a media company tries to open the Claude Code settings stored for the video team and gets a 400 response. An attempt to overwrite them would not get around the problem.

The response from the beta Claude Code Managed Settings API carries the error code `cmek_feature_unsupported`. It means the stored settings document currently cannot be read or replaced. She has two ways forward. If the video team still needs those settings, she contacts support. If the settings are no longer needed, she can delete the group's settings:

```
DELETE /v1/organizations/claude_code/managed_settings/rbac_groups/{rbac_group_id}
```

When the affected document is the organization's default settings rather than an RBAC Group's, the equivalent step is to clear the default by sending `null` in a POST to `/v1/organizations/claude_code/managed_settings/rbac_group_default`.